A public library's reading-recommendation agent connects to a catalog service and a room-booking service. The developer gave the stored catalog credential and the catalog server similar labels, expecting them to pair up, yet the catalog treats the agent as anonymous.

Claude Managed Agents (beta) pairs vault credentials with MCP (Model Context Protocol) servers by URL. A vault is a collection of registered credentials attached to a session through `vault_ids`. For a credential to be used, its `mcp_server_url` has to refer to the same server as the `url` in the agent's `mcp_servers` entry:

```python
{
    "type": "url",
    "name": "catalog",
    "url": "https://catalog.example.com/mcp",
}
```

When no credential in the vault matches, the connection is still attempted, only unauthenticated. If that server requires authentication, the session reports `mcp_authentication_failed_error`. The developer should give the credential the `mcp_server_url` `https://catalog.example.com/mcp`.